`EnvironmentWorker` is the TypeScript SDK class that runs an always-on worker for a Claude Managed Agents self-hosted sandbox (beta). It is imported from `@anthropic-ai/sdk/helpers/beta/environments`, and its `.run()` method polls for work and executes tools until cancelled. The client authenticates with the environment key as `authToken`.

```typescript
import Anthropic from "@anthropic-ai/sdk";
import { EnvironmentWorker } from "@anthropic-ai/sdk/helpers/beta/environments";

const environmentKey = process.env.ANTHROPIC_ENVIRONMENT_KEY!;
const environmentId = process.env.ANTHROPIC_ENVIRONMENT_ID!;
const client = new Anthropic({ authToken: environmentKey });
const ctrl = new AbortController();

await new EnvironmentWorker({
  client,
  environmentId,
  environmentKey,
  workdir: "/workspace",
  signal: ctrl.signal
}).run();
```